At a faculty meeting, a professor who teaches legal research worries that giving clinic students an AI helper will leave them unable to research on their own.

The `research-start` skill in the legal-clinic plugin, part of Anthropic's anthropics/claude-for-legal repository, addresses this in its design. Its title is "Research Start: Roadmap, Not Research," and it hands students unverified leads instead of finished research: likely statutes, areas of case law and search terms, all of which the student must run down.

The skill states the reason directly: "This is a pedagogical safeguard, not just an ethical one." In other words, withholding finished research is meant to protect the teaching as well as to meet an ethical concern. By the skill's account, students still learn to research, and "They just start from a better place."